**I created two `wag` credentials in Claude Managed Agents and both came back with the same `issuer`. It doesn't load in my browser either. Is something broken?**

Both observations are normal. In workload authorization grants, the by-request Claude API beta that lets an agent call an OAuth-protected MCP server as itself, the issuer URL identifies your organization in every grant, the short-lived JWT that Anthropic signs. All of your organization's `wag` credentials share one issuer, and the URL doesn't open in a browser.

It appears in the `auth` object of the creation response:

```json
{
  "type": "wag",
  "mcp_server_url": "https://mcp.example.com/mcp",
  "aud_tenant": null,
  "scope": "tickets:read",
  "issuer": "https://identity.anthropic.com/issuers/iss_abcdefghijklmnopqrstuv"
}
```

Copy that value so you can register it with the MCP server's authorization server.